**Q: Nobody left on my team remembers how half our legacy system works. How much of that can Claude dig out, and with what tooling?**

Anthropic's September 2026 guide "How to prepare for AI-driven code modernization projects" says Claude can do much of that discovery by mapping dependencies and documenting workflows that nobody remembers building. It points to the code modernization plugin, whose `assess`, `map` and `extract-rules` commands mine business rules with source citations that engineers can then review. The authors add a caution: Claude's discovery alone may not capture how a legacy system fully behaves. Interviews with business users and developers, together with internal documentation, can fill those gaps. Gathering this context may take time upfront, but they say its quality shapes every decision the agentic workflow makes later.